**Unit tests for a Claude coordinate converter (Python)**

Coordinate conversion fails quietly, which makes it a good candidate for tests with known answers. The code under test has two parts. `resized_size` recomputes the dimensions Claude resized an upload to. `to_relative_coordinates` divides a pixel position returned by Claude by those dimensions, x by width and y by height, yielding values in [0, 1].

```python
import math

def resized_size(width, height, max_edge=1568, max_tokens=1568):
    def fits(w, h):
        cols, rows = math.ceil(w / 28), math.ceil(h / 28)
        return cols * 28 <= max_edge and rows * 28 <= max_edge and cols * rows <= max_tokens
    if fits(width, height):
        return (width, height)
    if height > width:
        resized_h, resized_w = resized_size(height, width, max_edge, max_tokens)
        return (resized_w, resized_h)
    aspect_ratio = width / height
    lo, hi = 1, width
    while lo + 1 < hi:
        mid = (lo + hi) // 2
        if fits(mid, max(round(mid / aspect_ratio), 1)):
            lo = mid
        else:
            hi = mid
    return (lo, max(round(lo / aspect_ratio), 1))

def to_relative_coordinates(x, y, original_width, original_height,
                            max_edge=1568, max_tokens=1568):
    resized_w, resized_h = resized_size(original_width, original_height,
                                        max_edge, max_tokens)
    return (x / resized_w, y / resized_h)

def test_standard_tier_a4():
    rel_x, rel_y = to_relative_coordinates(462, 653.5, 1075, 1520)
    assert (rel_x * 1075, rel_y * 1520) == (537.5, 760.0)

def test_tiers_disagree():
    assert resized_size(1075, 1520) == (924, 1307)
    assert resized_size(1075, 1520, 2576, 4784) == (1075, 1520)
```

The first test covers the whole chain: recover the size, divide, then multiply by the original width and height. It passes no limits, because the defaults of 1568 belong to the standard resolution tier. Output from a high-resolution-tier model needs `max_edge=2576` and `max_tokens=4784`.

The second test records why the limits matter. One A4 page is shrunk under the standard limits and left unchanged under the high-resolution ones. Both calls return normally, so limits that don't match the model actually called displace every rescaled point and raise no exception. Calling code should take the limits from the same place it chooses the model.